Opening a Teams meeting transcript through Claude's Microsoft 365 connector takes both `OnlineMeetings.Read` and `OnlineMeetingTranscript.Read.All`. Other content in a work or school account needs one permission each: `ChannelMessage.Read.All` for a Teams channel, `Chat.Read` for a Teams chat, `Sites.Read.All` for a SharePoint page, and `Files.Read.All` for a file. Messages need `Mail.Read` and events need `Calendars.Read`, with `Mail.Read.Shared` covering shared mailboxes and `Calendars.Read.Shared` covering shared calendars. A single read-only tool fetches all of these by URI, so it has no one fixed permission. That tool is `read_resource`.